The product manager of a running club's training app reads through test answers and frowns. Asked about stretching, the assistant, which is Claude on Google Cloud's Vertex AI, pulled its information from a fitness blog nobody on the team had heard of. He wants answers that rest on authoritative material.

Restricting Claude's built-in web search tool with the `allowed_domains` field is particularly useful in this situation. It ensures that Claude searches only trusted domains, such as government health sites, instead of random fitness blogs with potentially unreliable information. His developer adds the field to the Python schema:

```python
web_search_schema = {
    "type": "web_search_20250305",
    "name": "web_search",
    "max_uses": 5,
    "allowed_domains": ["nih.gov"]
}
```

Because nih.gov is the only domain in the list, the unknown blog is no longer among the places Claude searches.